`test-generator` is the identifier of a sample test generation agent in the AI-Assisted Agent Generation Template, a file in the agent-development skill of the plugin-dev plugin (GitHub repository anthropics/claude-plugins-official). The author saves the agent as `agents/test-generator.md`. Its `whenToUse` field, the prose that says when to call the agent, names two typical triggers:

```json
"whenToUse": "Use this agent when the user asks to generate tests, needs test coverage, or has written code that needs testing. Typical triggers include proactive test generation after the assistant writes new functions, and an explicit user request for tests on a specific module. See \"When to invoke\" in the agent body."
```